Not every hit in the matter log means a demand letter belongs to an existing matter. A past matter of a similar type with the same counterparty probably remains distinct, yet it serves as precedent or context and helps shape the response strategy. A letter that matches nothing in the log is considered novel and handled as fresh. These two outcomes, type match and no match, are defined in the portfolio cross-check of the `/demand-received` skill in the claude-for-legal litigation-legal plugin.